# Glossary for comparing SIEM activities with Security posture results

These terms belong to the daily check that compares Claude Compliance API attestation activities, stored in a security information and event management (SIEM) system, with the Security posture endpoint's current results.

**First run.** The `evaluated_at` of the first 200 response that an organization returns. Keep it for each organization that returns a 200.

**Not read.** An organization that yielded no results on a run. This covers a 404, which the endpoint returns on every run for an organization it does not serve, and calls that still fail after paced retries, including 429 responses. A failed call never counts as a change.

**Pairing.** The link between the response's `status` and a stored activity's `status` while the attestation is in effect. `completed` goes with `attested_completed`. `accepted_risk` goes with either `attested_accepted_risk` or `failed_check_accepted_risk`. An activity with `control_failed` has no partner value in the response.

**Unrecorded change.** A change that the Activity Feed does not carry. An attestation can be older than the feed's first activity for its security control, and rarely a change has no activity at all.

**Placeholder.** A record that stands in for what one of the two sources lacks, kept apart from stored activities. Two Look into cases, in which the store lacks an activity, follow the placeholder rules:

- The response shows an attestation, but the store holds no activity for the control, or only activities older than `attested_at`.
- The entry has `status` `failed` with a `null` `current_value`, and the newest stored activity is absent or has a value other than `control_failed`. The store is missing an attestation as Failed, and you act once when `status` leaves `failed`.